Publishing on the Zoom Marketplace means creating a Public app, and there are two Public types to pick from. When individual users are the audience and the product is user-facing, the matching type is User-managed (Public). When organization admins do the installing and the product is an enterprise tool, the match is Admin-managed (Public). Internal tools fall under a third type, Account-level (Private), which only your own organization can see. This three-way breakdown comes from the Marketplace Publishing & ISV Guide in the partner-built Zoom plugin for Claude.